Halfway through a setup script for a travel-booking assistant, a developer has registered his company's cloud key with Claude Platform. He isn't sure what to pass to the next steps: the cloud provider's identifier, the friendly name he chose, or something else.

Creating an external key, the Admin API object for a customer-managed encryption key (CMEK), returns a response like this:

```json
{
  "type": "external_key",
  "id": "ekey_<id>",
  "display_name": "<friendly-name>"
}
```

The value he needs is `id`, the external key ID, which begins with `ekey_`. Both remaining calls use it. In the Python SDK, it is the argument to `client.organization.external_keys.validate`, and it is the `external_key_id` value in `client.organization.workspaces.update` when attaching the key. He can read it as the `id` attribute of the object that `client.organization.external_keys.create` returns.